Changing request headers without touching a shared `AnthropicClient` is done by copying it. The Anthropic C# SDK lets code describe the change as a lambda that receives the options and returns them through a C# `with` expression. The result is a separate Claude API client that sends the new headers, while the original stays unmodified. The method for this is `client.WithOptions(...)`.

```csharp
AnthropicClient original = new();

var withHeader = original.WithOptions(options => options with
{
    ExtraHeaders = new Dictionary<string, string> { ["anthropic-workspace-id"] = "wrkspc_..." },
});

// withHeader.Messages.Create(...) sends the header; original is unchanged
```